**Finding out which provisioned skills didn't load**

When one of an organization's admin-provisioned skills can't be loaded, the Claude Office add-in does not promote a later entry of the bootstrap `skills` array to fill the gap. A user can check what went wrong from the chat pane: at most three failed skills are named, the rest are counted, and skills still holding a copy from an earlier load don't appear. In Claude for M365 on third-party platforms, this note sits at the top of the list reached through + and then Skills.